Two questions reach a general counsel on the same morning: one about final pay for a departing warehouse worker, the other about a borderline exempt role. He wonders whether the list of follow-up options after each answer will be identical boilerplate. In the `wage-hour-qa` skill of the employment-legal plugin in Anthropic's claude-for-legal repository, each answer ends with a next-steps decision tree, meaning a set of possible actions for the lawyer to choose from. The tree has five default branches: draft the relevant document, escalate, get more facts, watch and wait, and something else. The skill calls these "a starting point, not a lock-in" and instructs Claude to customize the options to what it just produced. His two answers can therefore end with different trees, each fitted to its own question.